# Worked example: a Console Admin enables, tightens and removes a session limit

Priya is an Admin on her team's Console account. She wants to try Shortened session length, the setting that caps how long the organization's users stay signed in.

**Enabling it.** After logging in to Console as an Admin, Priya opens the Security page and finds the Policies section. She clicks "Enable" beside Shortened session length, and the dropdown offers three values: 1 day, 3 days and 7 days. She selects 7 days and confirms with "Enable."

**Tightening it.** Some weeks later she decides that 7 days is too long. The duration can be changed at any time, so she picks 3 days from the same dropdown. Moving to a shorter value has two effects:

- Marco's session is five days old. It is older than the new duration, so it expires immediately.
- Lena's session is one day old and was scheduled to expire beyond the new duration. Its expiration is shortened accordingly.

**Removing it.** Eventually Priya selects "Disable" next to Shortened session length. Sessions that are already active do not lose their deadline: each one still expires at its scheduled time. Lena, for instance, will be signed out once more when her current session reaches its expiration. Only new sessions go back to the default behavior, in which a session stays active as long as the user stays active.